**We've made this part before and have a routing at the current revision. With no model to approve, I take it rfq-to-quote goes straight to pricing?**

It does not. In Claude for Manufacturing's rfq-to-quote skill, a line with no model still stops at Gate 3, the estimator's confirmation checkpoint. For a repeat part, or any line with a current-revision routing, Claude shows the operation list the line would be priced from and the tolerance reading in place of a model. Nothing is priced until the estimator says yes. Since a line like this has no geometry estimate to hold the approval, the yes is recorded in the intake form's `gates_passed`.